A developer writing a chat bot that posts yesterday's Claude Code numbers for a newsroom's engineering desk loops directly over the parsed response. The loop yields three field names instead of usage rows.

Responses from the Claude Code Analytics API endpoint `/v1/organizations/usage_report/claude_code` are JSON objects, not bare arrays. There are three top-level fields. `data` is the array of usage records. `has_more` is a boolean that says whether another page exists. `next_page` is the cursor, an opaque token sent as the `page` parameter to fetch that page. An example final page ends with `"has_more": false` and `"next_page": null`.

In Python, with `body` as the parsed JSON:

```python
for record in body["data"]:
    print(record["date"], record["core_metrics"]["num_sessions"])

cursor = body["next_page"] if body["has_more"] else None
```

If `cursor` has a value, the bot needs another request before it posts totals.